**I treat any `failure` from Anthropic's key validation as "escalate to the KMS team." Too blunt?**

A little, because `failure` splits in two. After an encryption key event from organization webhooks (beta, Claude API), `POST /v1/organizations/external_keys/{external_key_id}/validate` returns a `status` that points to one of three steps:

- With `failure` and an `error` message that says to try again, do what the message says and validate again.
- With `failure` and any other message, troubleshoot the customer-managed encryption key (CMEK) to find the fix.
- With `success`, check every workspace that uses the key.

The last branch exists because validation tests one workspace at most. Your key management service (KMS) might still be refusing the others.